**Worked example: checking one chain with the single-agent-loop-kit**

Suppose a support system has two subagents that run together: one finds a record, and the next writes a change based on it. The skill in Anthropic's single-agent-loop-kit calls such a set a chain. It warns that the usual way a redesign goes wrong is a dropped handoff, in which the second agent never gets what the first one found, and that the eval notices this only on chains that have a task. The check therefore happens before any change.

**First, list the chains.**

```bash
python3 <skill folder>/scripts/chain_coverage.py <traces file> .claude/hillclimb/<flow> baseline --exclude <router>
```

Here `<flow>` is the short name of the eval. The output shows each set of agents that run together in production, the tasks that ran that whole set in the baseline, and whether they pass. A team with no trace export would instead read the chains from the router's rules and from prompts that mention other agents, labelling them as inferred.

**Next, open the chain's tasks.** For every chain of two or more agents, a task has to grade two things:

- the end of the chain, meaning the change in the systems (the action log or the record written), or for a read-only chain the fact the customer needed;
- each fact that had to survive a handoff, such as an id, date or amount, named from a production trace of that chain.

**Then judge them.** A task that checks only the wording of the reply does not cover this chain. One that confirms only that the first agent found the record also falls short. A task that fails today does not count until what it fails on has been written down. A passing task that grades the written change and the id passed between the agents does cover it.